**Q: Did Rahul Sengottuvelu say the best way to judge AI models is to look closely at what they can do right now?**

No, he argued nearly the opposite. Speaking with Boris Cherny, creator of Claude Code at Anthropic, the Ramp CTO said attention should go to the rate of change in AI models more than to "the current snapshot." Someone who watches that rate, he said, begins to see "the pattern of rising intelligence and agency." He described this as the ability of models to do more things. Sengottuvelu added that paying attention to the scaling itself had been very helpful for Ramp. He made these remarks in the Office Hours conversation "Building for the model that doesn't exist yet."